**Q: When I DM @Claude in Slack instead of using a channel, whose account does the work run on? I've already connected my Claude account.**

Yours. With Claude Tag, a one-to-one DM with `@Claude` from a member who has connected a Claude account runs on that member's own claude.ai account and uses that member's personal connectors. The work is attributed to you, unlike ordinary channel work, where Claude acts under its own service credentials.

Pull requests are the exception. The Claude GitHub App authors them from DMs as well, so a pull request you ask for in a DM won't have you as its author. All of this applies to members with a connected Claude account; DMs from members without one are handled separately.